An order flagged as expedite changes how a supplier is chosen in the StockPilot inventory workshop. Speed decides: the pick is whichever supplier has the smallest `lead_time_days`, provided its `min_order_qty` does not exceed the target order quantity, and the usual weighted score plays no part. The flag is raised by the `reorder-policy` skill, while the rule that responds to it is the expedite override in Anthropic's `supplier-selection` skill.